**Ten memory stores on one session: allowed?**

We keep a separate store per product area, and I'd like one Claude Managed Agents session to see all ten. Does self-hosting raise the cap?

**Answer:** Ten is too many. A session accepts up to 8 memory stores, so choose at most 8 of your stores for any one session. Self-hosting doesn't change how attachment works: sessions on self-hosted environments and sessions on cloud environments attach memory stores in exactly the same way. You list the stores in `resources` when you create the session. In the C# and Go SDKs that field is spelled `Resources`. Memory stores in self-hosted sandboxes are in beta on the Claude API, under the header `managed-agents-2026-04-01`.